**Singleton, delegate, subscribe: how the Zoom Video SDK for Linux is organized**

The Zoom plugin's video-sdk/linux skill, part of Anthropic's knowledge-work-plugins repository, presents one pattern as universal for the Zoom Video SDK and writes it as Singleton → Delegate → Subscribe. According to the skill, a developer who understands this pattern can implement any feature.

The pattern has three steps. First, the program gets a singleton, which in this SDK means the SDK object itself, a helper, the session or the users. Second, it implements a delegate, the set of callbacks that receive events. Third, it subscribes and uses the feature.

Video shows why the first and third steps are distinct. Helpers control only the local user's own streams. The call

```cpp
videoHelper->startVideo()
```

turns on your own camera and does nothing to bring other people into view. To see another participant, the application has to subscribe to that participant's VideoPipe.

What happens after subscribing depends on the platform. Windows and Mac offer a Canvas API, through which the SDK renders video. The skill flags as critical that this API does not exist on Linux. A Linux application is required to take video through the Raw Data Pipe and supply its own rendering. Displaying a remote participant on Linux therefore involves two pieces of work by the developer: subscribing to that person's VideoPipe, and drawing the raw video with code the application provides.